The recipe notes that a catering business keeps in a memory store read differently this week, and Rafael, the kitchen's systems person, wants to know when they changed and who changed them.

The Anthropic Terraform provider's `anthropic_beta_bedrock_memory` resource, which represents a text document in a memory store, answers the first question with two read-only timestamps in RFC 3339 format. `created_at` is when the memory was created, and `updated_at` is when it was last changed. Neither names an author. To find out who made the last change, Rafael follows `memory_version_id`, the `memver_...` ID of the version that holds the current content, and looks at `created_by` on that memory version.